Customer-managed keys are encryption keys that an organization holds in its own key management service, and they work with two storage arrangements for Claude data. With Enterprise Frontier Safeguards (EFS), the beta Zero Data Retention offering that writes to the organization's own bucket, using your own key is the recommended choice, and an Anthropic-managed key is the alternative. With Anthropic-managed storage on Claude Platform, the customer-managed key is one of the Enterprise Data Controls options, and using it can turn on Access Transparency.